The IHME GBD connector for Claude, which draws on the Institute for Health Metrics and Evaluation's Global Burden of Disease (GBD) study, includes five ready-made profiles in addition to direct queries. They are named Location, Location Comparison, Disease, Sub-cause Comparison and Risk-Outcome. A profile generates a narrative overview, and these overviews come with tables, charts and maps.